**Annotated listing: an eval of a screenshot-reading Claude app**

A developer ran `/claude-api build-eval` for an app that reads a screenshot and produces a chart file. Two days later the eval's directories looked like this:

```text
baseline/
  results.jsonl
  traces/
v1/
  traces/
variant_a/
  results.jsonl
  traces/
```

**`baseline/` is complete.** For an eval with a baseline alone, `results.jsonl` and `traces/` are the whole job, and the runner writes both. Change files (`change.md`, `change.patch`, before/after snapshots) are not expected here.

**`v1/` has a valid name but nothing to report.** The claude-api skill's report builder gets per-case scores, perf and tags from `results.jsonl`, which every variant must have. With that file absent, `v1` shows no data. Because `v1` is a non-baseline variant, it also needs the change files; that holds whether a person added the directory or `/claude-api hillclimb` did.

**`variant_a/` will not appear at all.** The builder accepts only `baseline` and `v<N>` as directory names and silently passes over the rest. Renaming the directory to `v2` makes it readable.

**The images need references.** To display the screenshots and charts inline, the runner saves them as sidecar files and points to them through the structured `attachments` slot. Placement follows direction. A screenshot is an input, so its reference goes on the case's row in `results.jsonl`. A generated chart is an output, so its reference goes on the relevant turn in the case's trace file.